A climbing gym's developer is writing a runbook so that anyone can restart the route-feedback agent's containers safely. The runbook should open with terminal setup, because Docker Compose commands for self-hosted Claude Managed Agents, including those that turn on the Files API (in preview), are affected by the shell's variables:

```bash
unset ANTHROPIC_BASE_URL ANTHROPIC_API_KEY ANTHROPIC_AUTH_TOKEN
export COMPOSE_FILE=docker-compose.yml:docker-compose.egress.yml
```

If the three `ANTHROPIC_` variables stay set, Compose passes their values to the server, which then uses them for model calls. The `COMPOSE_FILE` line is an example and applies only when the stack uses extra Compose files; it must list every file, including `docker-compose.yml` and any `docker-compose.override.yml`. A stack with a custom project name also needs that name exported as `COMPOSE_PROJECT_NAME`.